A sales coach wants a tool that looks up the recording of a particular call and then saves the audio so she can review it with the rep. Her developer wonders whether the lookup and the download need separate permissions.

They share one. In `granular-scopes.md`, the Zoom plugin for Claude's reference that matches Zoom API endpoints to granular OAuth scopes (the permission string each endpoint lists), the Zoom Phone endpoints "Get recording by call ID" and "Download a phone recording" both use `phone:read:call_recording`. It is listed in three forms:

```
phone:read:call_recording
phone:read:call_recording:admin
phone:read:call_recording:master
```

The developer chooses whichever form suits the app, and the same scope appears for finding the recording by its call ID and for downloading it.